A regional manager overseeing a growing set of solar and wind sites would like to inspect them more often, but each write-up takes so long that extra checks are out of reach. She asks whether faster reporting has changed this anywhere else.

At AES, a global energy company, it did. With Claude on Google Cloud integrated into its audit processes, audit reports that took two weeks to complete can now be generated in about an hour. Anthropic's case study describes this as a 99% reduction in audit time. The case study says the time saved allows AES to conduct more frequent and thorough safety checks across its expanding renewable energy assets. The manager's bottleneck is the one that AES removed: once a report took about an hour, running more checks became possible.